Getting critical workflows deployed in production for analyst teams was one of the subjects listed for a talk at Code w/ Claude 2026. Alongside it, the listing named evals (evaluations), MCP gateways and in-house MCPs. All four items appeared in the description of the same session, a talk about Claude Cowork called "Fighting financial crime with Claude Cowork".